# Troubleshooting: a Claude Code artifact doesn't work for its viewers

These entries cover organizations on Team and Enterprise plans. An artifact is a web page that Claude Code publishes from a session to claude.ai.

**The artifact won't load on the office network, although claude.ai itself opens.**
The viewer runs on claude.ai, but it fetches each artifact from a separate, sandboxed `*.claudeusercontent.com` origin. On a network with restricted outbound access, both `claude.ai` and `*.claudeusercontent.com` belong on the allowlist. If the page appears without its fonts or scripts, check the third-party hosts too, since artifacts can load typefaces and JavaScript libraries from them.

**A member can't create a public link.**
Public sharing begins switched off on both plans. An Owner enables it with **External sharing**, located beneath the **Artifacts** toggle in **Organization settings > Artifacts**, and members can then publish links that open without sign-in. An organization on customer-managed encryption keys (CMEK) can't share artifacts publicly at all.

**A public link that worked last week is now blocked.**
Ask an Owner whether **External sharing** was turned off. Doing so cuts off access through all existing public links, yet each artifact keeps the audience it had. Once the setting is re-enabled, access through the links resumes.

**Artifacts publish normally, but a status board can't pull fresh data.**
Such a page makes connector calls, which fetch data through MCP connectors each time someone opens it. The **Artifacts** toggle doesn't cover these calls. They have a toggle of their own, **Enable artifact connectors**, on a different page: **Organization settings > Capabilities**. Have an Owner check it there.